The Marketing plugin for Claude, which covers content creation, campaign planning, brand voice management, competitive analysis and performance reporting, can enforce brand standards automatically. Users get this by configuring two things, their brand voice and their style guide. Local settings are where that configuration is made, as the plugin's listing at claude.com describes.